Undoing an edit is not among the commands in the text editor tool version recommended for Claude Haiku 5.5 migrations. A developer whose Claude Haiku 3.5 or Claude Haiku 3 application uses the Claude API text editor tool should expect `undo_edit` to be absent after the move. The migration updates the tool so that its name is `str_replace_based_edit_tool` and its version is the one shown here:

```text
text_editor_20250728
```